An infrastructure architect at a power utility expects sophisticated attackers and wants a fleet of AI agents that recovers from failures with no person stepping in.

What he describes matches the Advanced-tier recovery capability in Anthropic's "Zero Trust for AI agents" guide: self-healing systems with automatic remediation. Advanced is aspirational for most organizations and a baseline for high-risk deployments.

The guide names three mechanisms. Agents are deployed with automatic restart on failure. Circuit breakers isolate failing components. Replacement agents are provisioned automatically when recovery fails. Together these remove the need for intervention entirely.

A caution comes with this tier: the fundamentals still matter. In the guide's words, "If you cannot reliably roll back to a known-good state, no amount of automation will save you." The architect therefore needs dependable rollback in place underneath the self-healing layer.